A URL policy for `navigate` and an approval callback are two examples of checks that a developer can configure on the browser and computer toolsets, which are in beta in Anthropic's Python and TypeScript SDKs. The SDK is what runs these checks. A call from Claude is sent on to the driver, the component that operates the browser or desktop, only if it passes the checks that were configured.